A junior research coordinator at a university hospital has been asked to draft the numbers chapter of a study plan for a new drug, and she has no idea what order the parts should go in. A ready-made outline exists in Anthropic's GitHub repository anthropics/healthcare. Its clinical-trial-protocol skill includes the asset `FDA-Clinical-Protocol-Template.md`, a suggested protocol format for Phase 2 and 3 trials funded by the National Institutes of Health (NIH) and run under an FDA Investigational New Drug (IND) or Investigational Device Exemption (IDE) application.

Section 9 of the template, Statistical Considerations, includes 9.2 Sample Size Determination, 9.3 Populations for Analyses and 9.4 Statistical Analyses. Under 9.4 come subsections such as 9.4.1 General Approach and 9.4.2 Analysis of the Primary Efficacy Endpoint(s). The template's preface says to keep every part in the same order and to mark any part that does not apply as not applicable.